Artemis lets security analysts work with their data in English, according to Anthropic's case study on the Claude-based platform. An analyst can ask to see suspicious commercial VPN usage across the organization, then follow up to review a detailed report, with context maintained across the interaction. Analysts can also hunt threats, build new detections through conversation and investigate specific alerts without knowing SPL, SQL, KQL or any other domain-specific language.